A developer is building a command-line assistant in Go that reviews pull requests. She has created a Claude Managed Agents session (a running conversation with a persistent agent) and wants the agent's output to appear in the terminal as it is produced.

The Go SDK (`github.com/anthropics/anthropic-sdk-go/v2`) exposes a session's activity as a stream of server-sent events (SSE) under its beta namespace, `client.Beta`. She opens the stream with the session ID and an empty params struct, then defers closing it:

```go
stream := client.Beta.Sessions.Events.StreamEvents(ctx, session.ID, anthropic.BetaSessionEventStreamParams{})
defer stream.Close()
```

`StreamEvents` returns a single value, the stream, so there is no error to check on that line. The `defer stream.Close()` goes directly after it, which closes the stream when her function returns. Agent messages, tool use and session status changes are all read from this one object.